**A scheduled job two steps away from the model change**

Take a translator agent in Claude Managed Agents (beta) that moves to a new Claude model. An editor agent lists the translator, so you update the editor to reference the translator's new version. A scheduled deployment runs the editor, and it is now behind, because that update gave the editor a new version as well. The deployment must be moved, along with any version pins on the editor and any agent that lists it. Model migrations cascade this way through agents that list other agents.